To find out why a key helper command failed in Claude Code, there are two places to look. A non-interactive run writes the specific reason to stderr after the prefix `apiKeyHelper failed:`. At the Claude Code prompt, the exit code, error output, or other detail of the most recent failure appears in the `apiKeyHelper` row of `/status`, marked `Failing`, until the command next runs successfully and the row goes away. Versions earlier than v2.1.274 listed only the credential source in `/status`.